A platform developer wrote a small shell script that fetches a token for his team's telemetry collector. It prints the bare token, and Claude Code now warns `otelHeadersHelper failed; telemetry is not being exported`.

The script is his `otelHeadersHelper`, which provides OpenTelemetry export headers to Claude Code. He starts by running `/status` in the session to read the failure detail, such as the exit code and error output. Then he makes the script meet these requirements:

- It exits 0.
- It does so within 30 seconds.
- It prints a JSON object of string header values on stdout.

A bare token misses the last requirement, so he changes the output to a JSON object. Had his organization deployed the script through managed settings, its centrally deployed policies, he would ask whoever maintains them to fix it.